Messages from Devi's volunteer-scheduling bot reach her Claude Code session, but Claude has no way to answer the person who wrote. Her server is a Claude Code channel, an MCP server that pushes events into a session, and it lacks a reply tool. (Channels are a research preview; Team and Enterprise organizations must explicitly enable them.)

With `tools: {}` in the server's capabilities, two TypeScript handlers fill the gap:

```ts
mcp.setRequestHandler(ListToolsRequestSchema, async () => ({
  tools: [{
    name: 'reply',
    description: 'Send a message back over this channel',
    inputSchema: {
      type: 'object',
      properties: {
        chat_id: { type: 'string', description: 'The conversation to reply in' },
        text: { type: 'string', description: 'The message to send' },
      },
      required: ['chat_id', 'text'],
    },
  }],
}))

mcp.setRequestHandler(CallToolRequestSchema, async req => {
  if (req.params.name === 'reply') {
    const { chat_id, text } = req.params.arguments as { chat_id: string; text: string }
    send(`Reply to ${chat_id}: ${text}`)
    return { content: [{ type: 'text', text: 'sent' }] }
  }
  throw new Error(`unknown tool: ${req.params.name}`)
})
```

The first advertises `reply` with two required strings. The second delivers the message through `send()`, her own outbound function, returns `sent`, and throws for any other tool name.